**Our organization uses customer-managed encryption keys. Structured outputs work for us on Claude Opus 5.5, so can we keep them on Claude Fable 5.2?**

No. With customer-managed encryption keys, structured outputs aren't available for Claude Fable 5.2 or Claude Mythos 5.2. That applies to both forms: strict tool use and JSON outputs. Remove `strict: true` from your tools and `output_config.format` from the requests you migrate.

Forcing a tool isn't a workaround, because forced `tool_choice` returns a 400 error on Claude Fable 5.2. Keep `tool_choice` at `auto`, write an instruction that names the tool, and validate both the tool input and the model's output in your own code.